A postdoc looking at a ranked table of computer-designed protein binders asks her labmate a blunt question: how would she know whether a top score means anything, if she has never seen what a real binder or an obvious dud scores on the same test?

Binder Gauntlet, a Claude Code skill in the GitHub repository anthropics/life-sciences for designing and checking de novo miniprotein binders, answers this with controls, sequences whose role as a positive or negative example is fixed in advance. They live in the `controls/` folder. The gauntlet, in its Part A3, runs them through exactly the screen used for the designs. Part 3 of the skill's `rubric.md` then reads the design panel against those controls. For the public PD-L1 sample, the controls include the natural partner PD-1, a shuffled sequence and unrelated folded proteins, so her designs have reference points on both sides.